**Archive Session Thread with curl on the Claude API**

Archive Session Thread, part of the Managed Agents beta, archives an execution thread that belongs to a session. On the Claude API at `api.anthropic.com`, the curl request looks like this:

```bash
curl https://api.anthropic.com/v1/sessions/$SESSION_ID/threads/$THREAD_ID/archive \
    -X POST \
    -H 'Content-Length: 0' \
    -H 'anthropic-version: 2026-10-21' \
    -H 'anthropic-beta: managed-agents-2026-04-01' \
    -H "Authorization: Bearer $ANTHROPIC_API_KEY"
```

The shell variables `SESSION_ID` and `THREAD_ID` fill the two path parameters, and `ANTHROPIC_API_KEY` holds the API key that authenticates the call.